**Q: Our organization got approved for the Life Sciences Verification Program back when we used the Claude Science desktop app. Did we lose that approval when the app closed?**

No. Life Sciences Verification Program (LSVP) access carries over to Claude Science in Claude. On Team and Enterprise plans, your organization's approval stays in place. For Enterprise, access still follows the custom roles that the program is assigned to, so the move doesn't change which roles determine who has it.

How it shows up for each member depends on their assigned use cases. One approved use case applies in Claude chats, while a member with several chooses one for each chat. Members who aren't sure what they have should ask their admin.